To avoid cutting off work that would have succeeded, a team running tasks on the Claude API first looks at tasks it has already recorded. It counts the ones a proposed value would have ended, then counts the right answers among them. With those numbers known, it sets the value higher than healthy tasks require. The same procedure holds for limits on seconds, on calls and on tokens.